**Q: A colleague told me I can drop in a link instead of typing out what our company does during the commercial-legal setup. True?**

Your colleague has it right. Part 1 of the Commercial Counsel plugin's cold-start interview (anthropics/claude-for-legal), titled "The team" and set at 2-3 minutes, accepts a link to your company website, your "about" page, your Wikipedia article or your latest 10-K. You can instead give one sentence on what you sell, to whom, and how: direct sales, channel, marketplace or subscription. The skill calls what the company does "the single most important context", because the playbooks (negotiating positions on contract terms) of a SaaS vendor, a hardware distributor and a services firm are completely different.